Sealed Safety Data and Transcripts both carry prompts and responses, but in different forms. They are two of the three data categories that a customer-owned bucket can hold under Enterprise Frontier Safeguards (EFS), currently in beta. In Sealed Safety Data, prompts and responses are stored together with model reasoning, and all of it is encrypted in Anthropic's format. A Transcript is a copy of a prompt and response in readable form, intended for the customer's team.